A message thread on the Claude API saves time only by letting later calls skip re-sending a conversation's history, and that sets its limits. It cannot speed up a task made of one call. It cannot shorten a wait that is measured on a task's first call. Code that rebuilds the conversation history gets no benefit either. With short prompts, the expected result of timing a thread is "can't tell".